**The notebook's check still complains about an old library**

Fatima, a data scientist, reuses a Python environment she set up long ago. She opens the Claude Cookbook tutorial "Introduction to Claude Skills" (October 14, 2025), which teaches Excel, PowerPoint and PDF generation, and the quick installation check shows a warning. Her installed anthropic package is out of date.

The tutorial requires the anthropic Python SDK version 0.71.0 or later. When the installed version is too old, the fix is:

```bash
pip install anthropic>=0.71.0
```

Installing is only the first half. She must then restart the Jupyter kernel so that the notebook picks up the new version. After the restart she reruns the installation check, and any remaining ❌ or ⚠️ warnings mean the setup steps need completing before she continues with Claude Skills.